Over 25 partner agents and products was the count Anthropic gave on November 4, 2026, after a round of new listings arrived for security, developer infrastructure, creative, and productivity work. The figure appeared in the Claude changelog and referred to Claude Marketplace, the catalog in which teams look for partner tools and services to use with Claude.